An engineering manager faces a crowded week: a review to write for a direct report, a hiring decision among several candidates, a training session to condense, and a team check-in whose commitments he has half forgotten. All of these conversations were recorded with tl;dv, the AI notetaker and meeting recorder for Google Meet, Zoom and Microsoft Teams.

The listing for the tl;dv connector for Claude suggests a request for each. To recap a standup or team meeting, its example is "What did the team commit to in Tuesday's standup?" Preparing a 1:1 or performance review draws on past one-to-one meetings: "Summarize my 1:1s with Dani over the last quarter." A webinar or training call becomes notes through a prompt such as "Key points from Thursday's onboarding session." For screening recruiting interviews, the listing offers "Compare how each candidate answered the design question."